`test-fixtures/corpus/threads/INC-2026.md` is a test fixture in Anthropic's oncall-kit GitHub repository, a reference kit for putting Claude in a team's incident channel. Its heading marks it as invented: "INC-2026 — 2026-06-12 (FICTIONAL — test fixture)". In the made-up thread, alerts-bot reports `runner-capacity` firing at 22:45 and Priya Shah picks it up. Shah looks at `runner.available` by pool, the autoscaler logs and a read-only `kubectl get nodes | grep NotReady`, then compares node image and driver versions against last known good. The root cause is an autoscaler stuck again on cloud API errors. A restart and an added retry fix it, and the incident is resolved at +24m.